**Q: In Claude for Government, can I type any domain into a sign-in rule? And can I route people by group there?**

You can't type a domain freely. An **email domain** sign-in rule in Claude for Government lets you pick only from your tenant's verified domains, and it compares that domain exactly against the domain of the user's email address. A rule for `example.gov` therefore doesn't match an address at `sub.example.gov`.

For group-based placement, use a provisioning rule instead. Provisioning rules match on directory groups that your identity provider has synced through SCIM, and they choose the organization for a person when your directory provisions or updates them.